**`claude-fable-5-2` and classifier declines**

`claude-fable-5-2` is the model ID of Claude Fable 5.2, whose requests may be declined by safety classifiers. The Messages API does not report such a decline as an HTTP error: the status is 200 and the body has `stop_reason` set to `"refusal"`. Nothing rescues the request automatically. Refusal fallbacks are an opt-in beta, and unless the request included the `fallbacks` parameter it simply stops. With the cURL response saved in `$response`, jq reads the field:

```bash
echo "$response" | jq -r '.stop_reason'
```